The `id` field on each item returned by the beta List Agents endpoint for Claude Managed Agents on Amazon Bedrock is the agent's unique identifier. It starts with `agent_`, may continue with `local_`, then has `01` and 22 more letters and digits. A sample value is `agent_011CZkYpogX7uDKUyvBTophP`, and the full pattern is:

```
^agent_(local_)?01[1-9A-HJ-NP-Za-km-z]{22}$
```